Lena works on identity systems and is extending Anthropic's Python SDK. She wants to pass a new argument to user-supplied functions, but some were written before that argument existed. She needs a way to find out which functions can take it.

The `CLAUDE.md` guide in anthropics/anthropic-sdk-python starts from a preference: type the input and branch on the type, rather than read a callable's signature. Reading a signature when a type would do is listed as a design mistake.

Her case fits the exception. The guide accepts that reading a signature is sometimes needed for backwards compatibility, such as for a callback written before a parameter existed. Its example is `accepts_force_refresh` in `lib/credentials/_cache.py`. For that job, contributors use `signature_without_evaluating_annotations` from `_utils`, not `inspect.signature`. Lena follows that example and calls the `_utils` function.